**Why an agent can't edit its attached file**

If an agent on self-hosted Claude Managed Agents can read a file in its sandbox but has no way to overwrite it, check the path. Everything that arrives under `/mnt/session/uploads` is read-only. Results that a client should download belong under `/mnt/session/outputs`. Files reach the uploads directory when you attach them as session resources, part of the preview Files API, which is the route to use when an agent should work on a file in its sandbox.